`response.usage` is a field on the response that a `client.messages.create` call to the Claude API returns. It reports the number of input tokens and output tokens for that request, and those counts are what the bill is calculated on. This Python example, in which `client` is a Claude API client and `prompt` is a string, prints the field for Claude Sonnet 5:

```python
response = client.messages.create(
    model="claude-sonnet-5",
    max_tokens=300,
    messages=[{"role": "user", "content": prompt}],
)
print(response.usage)
```